**I'm typing the `effort` setting for our TypeScript wrapper around Claude Managed Agents. Is it a number, an enum, or something nested?**

It's a named level with five values: `low`, `medium`, `high`, `xhigh` and `max`. The setting sits in the `model` config object next to the model `id`, and Managed Agents (beta) accepts the level in two forms. One is the level as a string. The other wraps it in an object whose `type` is the level:

```
{id: "claude-opus-5-6", effort: "medium"}
{id: "claude-opus-5-6", effort: {type: "medium"}}
```

Your type is therefore a union of the five strings and `{type: <one of the five>}`. If the wrapper also builds per-session `model` overrides, expose `effort` there too, since the agent's own level isn't carried into an override.